A language-tutoring app offers a free tier and a paid tier, both on Claude Sonnet 5.6. The plan is to show lesson-building status notes to paying learners only, on the assumption that free sessions will then cost less to run.

The notes in question are progress updates, which Claude writes between tool calls. The Messages API shows their text when `thinking.display` is `"updates"` and the beta `thinking-display-updates-2026-08-18` is sent. Leaving them hidden brings no discount. Each update is billed as output tokens at its full length, whether or not the app shows it, and the readable text is only a summary of that full note.

Reserving the status line for the paid tier can still be a product decision, but the cost model should count any updates written in free sessions as output tokens too.